Last spring, a trivia-night app's company was invited to try a Claude feature that only some organizations could use, and the Python backend now depends on it. The developer porting the app to Claude Models on Google Cloud (Anthropic managed) plans to keep sending the same `anthropic-beta` header and expects nothing else to change.

The header is indeed the Claude API's on this platform, but the access is tied to the organization that received it. Setup creates a new Anthropic organization, separate from the company's existing one, and a beta limited to selected organizations isn't inherited by it. The new organization needs the same access itself.

Before pointing production traffic at the beta `AnthropicGoogleCloud` client, the developer should list every restricted beta the app uses and confirm that the new organization has access to each.